A screenplay continuity checker sends a long script to the Claude API with every question and relies on prompt caching. To compare reasoning depths, its developer flips the depth every few questions within one running session, and the costs jump around with no pattern.

She is changing top-level effort (`output_config.effort`, on models that expose an effort parameter), and doing that mid-session invalidates the prompt cache, which distorts the comparison. An effort sweep, meaning a replay of the same sample at each level, takes two precautions. First, every level is tested in a separate session. Second, all sample requests are completed at one setting before the next setting starts, in a stable order, so that cache reads are comparable across settings.

If the cache meters still differ materially afterwards, she reports that and weights her reading toward output-side cost.